The default tolerances in the ap-processor skill of Anthropic's small-business plugin are asymmetric on purpose. When a vendor bill is matched against the purchase order and the receiving record, any quantity overage is flagged, while a price variance has some room before it is flagged. The skill explains the difference directly: "Being billed for more units than arrived is theft or error every time; a small price move is often just a market." These defaults apply when the owner has no tolerance policy.